# Troubleshooting: a Claude plugin someone shared with me isn't working

These entries are for a member of a Claude Team or Enterprise organization who received a plugin through a colleague's **Share**.

**The plugin is in my list, but it isn't on.**
It is probably waiting for you to turn it on. On a Team plan, everything that a colleague shares arrives turned off. On an Enterprise plan, a plugin arrives turned off when it has more than one skill, or when it has commands, agents, hooks or connectors. Open the plugin and turn it on.

**Claude asks for confirmation when I turn it on.**
This is expected when the plugin includes something that runs on your computer. A local MCP server and a hook are two examples. Claude asks you to confirm before the plugin is turned on.

**It worked before and is now off.**
Your colleague may have edited it. While you have the plugin turned on, their new versions reach you wherever you use Claude, chat on the web included. A new version can switch the plugin off for you, for instance when it adds a hook. You can turn it back on.

**The plugin's connectors don't use my colleague's sign-in.**
Connector sign-ins don't travel with a share. Add or connect each of the plugin's connectors with your own account.

**I can't edit the plugin.**
Recipients can't change anything in a shared plugin. You can view it, use it, and turn it on or off. It remains among your plugins for as long as your colleague shares it with you.